Two review rounds, one after the other, look like a lot to the makers of a wedding-seating planner. They want people who add their connector in Claude to be able to create an account on launch day.

The feature is sign-up from your connector, part of signing in with Claude, which is a Beta Service. It shows a dialog box in Claude that offers **Continue with Claude**. When the team publishes its OAuth app for review, the Claude Console's dialog box might display **Include your connectors**. If it does, the connectors can go in with the app's review, and Anthropic can turn on the dialog box in Claude as soon as it approves the app.

The team should include connectors only if it can show its Claude sign-in button to everyone at that point. People who sign up through the dialog box need that button to sign in again.